All model traffic at a property-maintenance company passes through a shared internal gateway. The team behind a plumber-scheduling bot on Claude Sonnet 5.6 keeps getting 400 errors on later turns, though their code never edits history, never rebuilds the system prompt, and never touches the tool definitions.

The gateway is the next place to look. Claude Sonnet 5.6 has preserved thinking and runs a prefix check, which fails if `system`, `tools`, or an earlier message changed after Claude produced a thinking block, or if a block between others was left out or moved. Append-only code is enough only when nothing rewrites requests on the way.

When requests pass through a library, proxy, or gateway, compare what it sends with what the application sent. Differences in `system`, `tools`, earlier messages, or thinking blocks are the ones that the check can fail on.